Four questions deserve written answers before a team relies on Claude in Slack: what tone it takes, what work is in scope, which matters go to a human, and what it must never touch. Those answers become the pilot channel's instructions for Claude Tag, written on the first day. Alongside them, admins confine elevated credentials to private-channel scopes. For a channel where Claude should speak only when tagged, the relevant value is `Only when @-mentioned`, found under the `How Claude participates` setting.